An Owner account (Owner or Primary Owner) that could be compromised changes how the MCP tunnel check begins in Claude Enterprise. Secure that account before doing anything in the check itself. After it is secured, go through every active tunnel in turn, with the engineer listing the expected certificate authorities (CAs) and the Owner reviewing each tunnel's certificates and tokens against that list.